**Removing a finished message batch**

*My Claude batch is done and I've saved the results. Do I have to wait for it to age out, or can I clean it up now?*

You can clean it up now. The Message Batches API lets you delete a batch at any time after processing, using this endpoint with your batch's ID in place of `{batch_id}`:

```
DELETE /v1/messages/batches/{batch_id}
```

There's no need to wait out the retention window, under which request and response data is stored for up to 29 days from batch creation. The condition to remember is that this direct deletion applies after processing. A batch that is still in progress must be canceled first and deleted afterward.